# The reach of Claude Tag's session retention period

A Claude Tag session is the record Anthropic stores of Claude's work in one Slack thread, channel, or direct message. Enterprise plan organizations can have these sessions removed once they have gone 30 to 36,500 days without activity, using the **Retention period for Claude Tag sessions** setting. The rule applies to everyone, with no exemptions for a channel or a person, and it includes sessions whose inactivity already exceeds the period. Deletion is permanent and sends no notification.

Inactivity is measured against a specific idea of activity: a message, reaction, edit, or button click that reaches Claude, or work that Claude performs in the session. Merely viewing a session in Slack is not activity. When Claude starts a separate session to handle part of a task, that session is judged on its own activity alone, so it may be deleted while people are still using the thread it came from.

Several kinds of data survive the setting: Slack messages and files, memory (the notes Claude saves), artifacts (pages a session published to claude.ai), network events, routines (scheduled and run-once tasks), and the ongoing session of a routine that is on.

Two things fall outside it altogether. One is the earlier Claude in Slack. The other is a one-to-one direct message session that a member starts while their Claude account is connected through another organization or a personal plan.

Finally, some sessions can outlast the period. Examples are sessions from early access, runs of older routines, and coding sessions that Claude starts on a member's own account from a direct message.